**We got an adverse ruling and I have to tell the client. I assume the legal-clinic client-letter skill isn't the tool for that?**

Your assumption is correct. The client-letter skill in Anthropic's claude-for-legal legal-clinic plugin lists bad news among the things it does not do, and it names three examples: a case closing, an adverse ruling, and telling someone the clinic can't help. Its reasoning is that these messages "need thought, not a template." The skill's instruction is to flag them for the professor. Its templates are limited to routine correspondence such as confirming an appointment, requesting documents or noting that something was filed.